**When an Android Zoom Integration Will Not Join or Will Not Leave the Sample**

The GitHub repository anthropics/knowledge-work-plugins contains a partner-built Zoom plugin for Claude, which is meant for planning, building and debugging Zoom integrations. Its meeting-sdk skill includes a troubleshooting page titled "Android Common Issues", stored at `partner-built/zoom-plugin/skills/meeting-sdk/android/troubleshooting/common-issues.md`. That page addresses four problems with the Zoom Meeting SDK on Android: initialization succeeds but the join fails immediately, an integration works in the sample but fails in the app, a custom UI is unstable, and version drift causes breakage. The first two problems are covered here.

In the first problem, the SDK initializes successfully and the attempt to join a meeting then fails at once. The guide lists three checks. The developer should verify that the signature is fresh and that the role is correct. The meeting number and passcode should be confirmed as exact values. Finally, the auth path must align with the join or start path, which is the distinction between an attendee and a host.

The second problem appears when the sample works and the developer's own app does not. Two of the guide's three checks are comparisons. One covers the manifest permissions and the rules for ProGuard/R8, Android's code-shrinking tools. The other covers the dependency graph of Gradle, the build system, where the developer looks for collisions. The third check is to confirm lifecycle ownership, and the guide specifically names how the app handles the recreation of an Activity, Android's screen component.